**Q: My MCP tool takes a while to finish. How does the server know where to send "still working" updates?**

It uses a progress token supplied by the client. The `apps-sdk-messages.md` reference in the `build-mcp-app` skill, part of the `mcp-server-dev` plugin in anthropics/claude-plugins-official, says an MCP (Model Context Protocol) server should emit progress notifications for long-running operations. The client sends a `progressToken` in the request's `_meta` field, and the server emits its notifications against that token. The server does not make up the token. It reads the value from the incoming request and includes the same value in each `notifications/progress` message it sends while the work runs.